The claude-api skill, built into the latest version of Claude Code, gives developers a way to start building with Claude Managed Agents, Anthropic's suite of APIs for cloud-hosted agents. Jess Yan's article "Product development in the agentic era" says developers can get started by giving Claude this prompt in Claude Code:

```
start onboarding for managed agents in Claude API
```